Volunteers at a food bank type questions like "How many pounds of canned goods arrived per site?" into a small app, which pastes the whole donation log into a Claude API prompt. The sums come back wrong, and each question is expensive.

A table that Claude has to compute over belongs outside the prompt. The developer uploads the log with the Files API and gives the request code execution, so Claude queries the file by running code instead of reading every row as input.

Anthropic compared the two approaches on 25 aggregate questions over a public CSV, with no prompt caching in either. With the table pasted in, Claude Sonnet 5 got 7 of 25 right and the run cost $5.01. With the file uploaded and code execution available, Claude Sonnet 5 got 25 of 25 right for $0.40.